**Network outage recovery in Claude Code 2.1.359**

Claude Code's recovery from short network outages got faster in version 2.1.359, released January 5, 2027. After the update, Claude Code retried within seconds of the network returning, where it had previously waited up to 40 seconds. The improvement came with one condition: it was described for setups in which no hooks are configured.